**Q: I'm 34 and my Claude account just got disabled because the system thinks I might be underage. Pretty frustrating! Is the account gone, or is there some way to get it back?**

You can get it back by proving your age. When Anthropic disables a Claude account over indicators of minor activity (signs that someone under 18 may be using it), you have the option to verify your age with one of its third-party providers, Yoti or Persona. Look in the notification email for the verification link and follow it. Reinstatement depends on the outcome: if you pass the age verification process, Anthropic reinstates your account.